# True or false: data handling and Claude API trace export

These statements concern OpenTelemetry tracing for the Claude API. A destination is where the API sends its spans, the steps that make up a trace. Full content (`content` in the Anthropic SDK) is the content mode that adds model prompts and responses to the metadata in those spans.

**"Zero data retention rules out Full content."** False. The mode remains available. For Messages API requests, the API keeps the exported content in memory only, until the destination receives it.

**"Using OpenTelemetry changes how Claude Managed Agents retains data."** False. Its retention is unchanged by OpenTelemetry, and Claude Managed Agents is not eligible for zero data retention.

**"A destination set to Full content always exports prompts."** False. For an organization that has a HIPAA or FERPA data-handling restriction with Anthropic, destinations send metadata alone, whichever mode is selected.

**"Under that restriction, some metadata is withheld too."** True. Destinations omit `user.id`, the `custom_id` of batch requests, and refusal categories.

**"The HIPAA or FERPA restriction also strips SDK spans."** False. Spans that the SDK emits are not affected.

**"Once content is delivered, the observability platform's settings control it."** True. The platform stores prompts and responses under its own access and retention settings, so compare them with your organization's requirements.

**"Full content supports more than failure debugging."** True. Besides explaining failed runs, it helps explain slow ones, lets you read whole conversations, and supplies real traces for evals.